To keep follow-ups tracked, a user can ask Claude to create a new action item, update an existing one or search among them. The same user can have Claude search scratchpad notes and refer to them together with meeting history. Both abilities come from connecting Wispr Flow, according to that integration's listing in the Claude marketplace.